**Worked example: reading the Archive Federation Issuer response**

An administrator archives a federation issuer named `github-actions` through the Claude API, using an OAuth access token with the `org:admin` scope (the endpoint does not accept Admin API keys). The request has one path parameter, the string `federation_issuer_id`, which identifies the issuer to archive. Here it is `fdis_01SDCCSbTxrXDpWc1phhtcfK`, so the call is:

```
POST /v1/organizations/federation_issuers/fdis_01SDCCSbTxrXDpWc1phhtcfK/archive
```

The request may also carry an `anthropic-version` header, an optional string.

The 200 response is a `FederationIssuer` object, the record of an external OIDC identity provider that the organization trusts for the RFC 7523 jwt-bearer grant. An excerpt of an example response:

```json
{
  "id": "fdis_01SDCCSbTxrXDpWc1phhtcfK",
  "archived_at": "2019-12-27T18:11:19.117Z",
  "archived_by_actor_id": "archived_by_actor_id",
  "issuer_url": "https://token.actions.githubusercontent.com",
  "name": "github-actions",
  "type": "federation_issuer"
}
```

The `type` is `"federation_issuer"`, and the example `id` begins with `fdis_`. The full example body also contains `check_jti`, `created_at`, `created_by_actor_id`, `jwks`, `jwks_polling_disabled_at`, `max_jwt_lifetime_seconds`, `poll_status`, `updated_at` and `updated_by_actor_id`. Within it, `jwks` has the `type` `"discovery"`, and `poll_status` holds `consecutive_failures`, `last_fetched_at` and `next_poll_at`.

Suppose the administrator loses the output and sends the identical request again. Because the endpoint is idempotent, the second response returns the same issuer, and `archived_at` still reads `2019-12-27T18:11:19.117Z`.